**Test a Telemetry Destination on Claude Platform on AWS**

On Claude Platform on AWS, the beta Test a Telemetry Destination endpoint is called at a regional `aws-external-anthropic` host. The curl request is signed with SigV4, using AWS credentials, and includes the session token and the workspace ID as headers.

```bash
curl https://aws-external-anthropic.$AWS_REGION.api.aws/v1/organizations/telemetry_destinations/$DESTINATION_ID/test \
    -X POST \
    -H 'anthropic-version: 2026-10-21' \
    --aws-sigv4 "aws:amz:$AWS_REGION:aws-external-anthropic" \
    --user "$AWS_ACCESS_KEY_ID:$AWS_SECRET_ACCESS_KEY" \
    -H "x-amz-security-token: $AWS_SESSION_TOKEN" \
    -H "anthropic-workspace-id: $ANTHROPIC_AWS_WORKSPACE_ID"
```